The Excel export of the draft rebalance plan in the portfolio-rebalance-review skill, part of Anthropic's Claude for Financial Advisors plugin, has a rule for certain cell contents. Any cell whose text begins with `=`, `+`, `-` or `@`, meaning a security name or note taken from a pasted or uploaded holdings list, is written as a text cell. That is done with a leading apostrophe or with the writer's explicit string type. Such a cell is never written as a formula.